The Excalidraw plugin in the Claude marketplace is the official Excalidraw MCP app. Its listing describes it in one line as an "MCP for creating interactive hand-drawn diagrams in Excalidraw". The app allows users to build interactive visual applications right in Claude, and the marketplace page offers it through an "Add to Claude" link that opens in a new tab.